**The Prospect Summary Template in Claude for Financial Advisors**

Claude for Financial Advisors is an Anthropic plugin that gives financial advisors ready-to-run workflows for Claude Cowork. It is a set of skills written as plain instructions in Markdown and JSON, and its GitHub repository, anthropics/claude-for-financial-advisors, is a reference implementation that is not actively maintained. One of those skills, prospect-intake, comes with a template for summarizing a prospect's accounts, stored at `skills/prospect-intake/templates/prospect-summary-template.md`.

The document opens with the title "[Prospect Name] — What We Reviewed". Directly beneath it, one line carries the date the summary was prepared and the name of the advisor. Three numbered sections follow: Accounts in Scope, Holdings Snapshot and Total Assets Under Review.

The first two sections are tables. Accounts in Scope has three columns, which record the account type (the template's example is a Traditional IRA), the custodian or provider, and the statement date. Holdings Snapshot pairs an account label with the tickers or fund names held in that account:

```markdown
## 2. Holdings Snapshot
| Account | Holdings |
|---|---|
| [account label] | [tickers/fund names — or "— not shown on file provided"] |
```

The third section is a single line giving the total across all accounts as a dollar figure.

Gaps in the supplied file are handled with one fixed phrase, "— not shown on file provided". It can stand in for a custodian or provider name, a statement date or an account's holdings. The same phrase replaces the dollar total if the value of any account couldn't be read.